**Campfire's bank reconciliation and data integration**

Campfire, an accounting software provider, integrated Claude to power automated bank reconciliation and intelligent data integration in its platform. The reconciliation capability parses bank statements and identifies discrepancies. The data integration capability merges external data with Campfire records for tasks like budget vs. actual analysis. Anthropic's case study lists both alongside the Ember AI chat interface as key Claude-powered capabilities.